**Q: In my Zoom App, some things should belong to one breakout room, like that group's notes, but the agenda should show up for everybody. How would you organize the storage?**

Key the two kinds of state by different IDs. The breakout room guide in the Zoom plugin, a partner-built Claude plugin in `anthropics/knowledge-work-plugins`, shows this pattern:

```javascript
const { meetingUUID } = await zoomSdk.getMeetingUUID();
const context = await zoomSdk.getMeetingContext();
const parentUUID = context.parentUUID || meetingUUID;

const roomState = await loadState(`room:${meetingUUID}`);
const globalState = await loadState(`meeting:${parentUUID}`);
```

Room-specific state, such as room discussion notes, is keyed by `room:${meetingUUID}`, since `meetingUUID` is unique per room. Global state, such as a meeting agenda visible in all rooms, is keyed by `meeting:${parentUUID}`, since `parentUUID` is the original meeting's UUID.